A bike-share operator has pushed its images and created its database for a fleet-repair agent. The engineer now has to tell the Kubernetes install where those pieces are.

For self-hosted Claude Managed Agents, that information goes in `cma-server-values.yaml`, the values file for the `cma-server` Helm chart:

```yaml
earlierNames: false   # a new install
image:
  registry: us-docker.pkg.dev/my-project/cma
database:
  url: host=10.20.0.5 port=5432 user=cma_server dbname=cma_server sslmode=require require_auth=scram-sha-256
environments:
  - name: default
    namespace: cma
release: 1.2.3
```

`earlierNames: false` is the setting for a new install. `image.registry` is the registry that received the images, and `database.url` carries the operator's own database address. If that database doesn't store passwords as SCRAM, she leaves `require_auth` out of the URL. The `environments` entry names the environment `default` and the sandboxes' namespace, `cma`. She sets `release` to the version used as the image tag.